**Q: Why does `ant models retrieve` open an interactive screen in my terminal but print plain JSON when I pipe it somewhere?**

That is the default behavior of the `ant` CLI for the Claude API, and it depends on the kind of command and where the output goes. List and retrieve commands open the interactive explorer, a terminal interface for browsing responses, when they write to a terminal. When piped, the same commands print indented JSON. Commands that create or modify a resource have a different default, the `auto` format, which prints indented JSON.

To choose for yourself, pass `--format`, which overrides either default. This command prints a model as YAML even in a terminal:

```bash
ant models retrieve --model-id claude-opus-5-6 --format yaml
```